The ticket-triage skill in Anthropic's customer-support plugin states among its best practices that a support ticket should be categorized by its root cause, not just by the symptom the customer describes. The skill assigns each ticket a primary category such as bug, account or integration. Its category tips give an example of the rule: a customer who cannot log in because of a bug has a Bug ticket rather than an Account ticket.